**Q: Our tracing backend routes data by resource labels. Can I tag the telemetry that Claude for Excel and Word sends us with an environment or team name?**

Yes. The Claude for M365 add-in (Excel, PowerPoint, Word, and Outlook) has a configuration key, `otlp_resource_attributes`, that adds attributes of your choice to the OpenTelemetry resource of every span and log record it sends to the collector you operate. It fits two needs: a collector or tracing backend that routes or filters on resource attributes, and recording which team or user a span belongs to.

Two limits apply. Your attributes are not added to the metrics the add-in sends to Anthropic. The key is also ignored when users sign in with a Claude account.